Claude Cowork can be used to plan a new team member's first 90 days once the hire is made. The plan that Claude draws up does not begin on the start date. It opens with the paperwork and setup that come before day one. Claude Academy's nonprofit hiring tutorial shows this step after an operations manager chooses her new development associate.